A request that uses `output_config.format` or `strict: true` on Claude Opus 5.5 can need both removed when it moves to Claude Fable 5.2, and Claude Mythos 5.2 has the same restriction. The application then validates responses and tool inputs itself, and steers tool use with `tool_choice` on `auto` plus an instruction naming the tool. This applies to organizations with customer-managed encryption keys, or CMEK, where structured outputs, meaning strict tool use and JSON outputs alike, aren't available for those two models.